The refund-denial example for the ticket-deflector skill, in Anthropic's Small Business plugin, names three things that a good declining reply does. It says no early and plainly. It gives the reason once, without apologising for the policy twice. It lands on the thing the customer can actually do next. In the sample draft to a fictional customer, the no reads "our returns window is 60 days, so I can't refund the mixer," and the reply closes by asking for a short video so the warranty claim can be opened.